Claude for Small Business is a package from Anthropic that bundles connectors with ready-to-run workflows. Its availability was announced in the Claude changelog, which filed the entry under the Claude product and the Plugins feature. The connectors link Claude to tools that small businesses already depend on, and the workflows are prepared jobs that Claude can carry out in those tools once they are connected.